Four tool names appear together on one finance listing in the Claude plugin marketplace:

- `list_businesses`
- `select_business`
- `list_business_users`
- `query_transactions`

Two of them start with `list_`, one with `select_` and one with `query_`. All four belong to the Digits plugin, found at claude.com/marketplace/plugins/digits, whose listing describes it as a way to track and analyze finances with Claude.